An airline's crew-scheduling team keeps a spreadsheet of who may administer its agent server, although the company directory already sorts people into groups.

With single sign-on, a self-hosted Claude Managed Agents server reads those groups from the caller's OpenID Connect (OIDC) token. The `roles` list, inside the provider's issuer entry under `auth.issuers` in the settings file, maps each group to `admin`, `developer`, or `user`:

```yaml
roles:
  - group: cma-admins
    role: admin
  - group: "eng-*"
    role: developer
```

A scheduler in both `cma-admins` and `eng-crew` matches twice and becomes `admin`, because the highest matching role wins. A caller whose groups match no entry receives `403`, and the server's log line contains `token holds no role`.

Entries like these aren't safe with providers such as Google and GitHub Actions, which sign tokens for all their customers under one issuer URL.